**Are workload authorization grants generally available yet?**

No. Workload authorization grants (WAG), the Claude Managed Agents feature that lets an agent call an OAuth-protected MCP server under its own identity, are in beta on the Claude API. Access is by request, so your organization has to ask for it at claude.com/form/workload-authorization-grants before using the feature. Requests that use WAG carry the Managed Agents beta header:

```
anthropic-beta: managed-agents-2026-04-01
```

You need both pieces. The header goes on the request, and the access is granted to the organization as a whole after you submit the form.